Linked organizations, meaning Claude organizations linked under a parent organization, change how many keys a project tag integration needs. Requests to the project tag endpoints, which are in beta and work on claude.ai projects, use an Admin API key. Each linked organization needs an Admin API key of its own, so a single key can't be reused across all the organizations under the same parent.